**Claude Science: Research and analysis** is one of the two sets of plugins offered during Claude Science setup in Claude. It consists of the **Claude Science** plugin and is meant for any field of research. The plugin's skills let a user analyze data, check papers, and make figures with Claude. Running an analysis in a Claude Science chat requires this set.